**Automating the merge after parallel Claude Code work**

Once features built in separate Git worktrees (full project copies, each on its own branch) are complete, Claude Code can carry out the merge for you. The instructions follow a fixed order: enter the worktree directory, look at its latest commit, return to the root directory, merge the worktree's branch, and deal with any conflicts. Commands such as this one list the conflicts:

```text
git status
```

Saving those steps as a custom command, for instance `merge_worktree.md` in `.claude/commands`, makes them reusable.